# Decision guide: can this feature rely on images from MCP tools?

The MCP connector (beta) lets the Claude Messages API call tools on remote Model Context Protocol servers. With `mcp-client-2026-11-21` as the only MCP beta header, it can also deliver their screenshots and charts. These questions show whether a planned feature will receive them.

**Do the model and platform allow images?** Claude Mythos Preview and Claude 4.7 or earlier models never get tool images, because the API always omits them. The same holds on a Microsoft Foundry deployment hosted on Azure. Either condition has to change before images can arrive.

**Is the header present, and did the tool succeed?** Images are always withheld from a request without `mcp-client-2026-11-21`, and also whenever the tool reports an error.

**What does the tool produce?** Prefer still JPEG, PNG, GIF, or WebP files. Other formats, animated images, and very small images can be left out, and so can images that are too large or too many.

**What else is in the request?** Omission is possible when tool result clearing is on, or when the request includes a tool or MCP server that the API recognizes as a health or finance service. An image returned after a fallback model takes over can be omitted too.

**How is the account configured?** An organization or workspace that uses zero data retention, Access Transparency, or customer-managed encryption keys can have images left out.

**How long will conversations run?** Continuing means sending the assistant message back unchanged, and the tool images it contains count toward the new request's image limits.

The "always" cases block delivery outright. For the "can" cases, whose list isn't exhaustive, handle a `text` block arriving in the image's place.